**Finding the answer behind an approval requirement**

To see what a classifier concluded about a pull request, and so part of what shaped the list of required approvers, open the comment that Claude left on the pull request. Claude Approvals puts the answer under the heading **Classifier results**. If it's absent, check whether the policy reads that classifier in a `reuse` condition, the kind that says what continues to count after a push, because such an answer isn't shown there. This applies to the Claude Approvals public beta on Team and Enterprise plans.